Mapping is needed when a task queue reports states like "queued", "in_progress" or "cancelled" and those tasks back async tools in the Claude Messages API. The `status` field of a `tool_result` block accepts `"running"`, `"completed"` and `"failed"`, and nothing else is valid. Each queue state has to be translated into one of the three before the request goes out. A block that passes through "in_progress" unchanged is rejected with the 400 error `Input should be 'running', 'completed' or 'failed'`.